**How do I kill a Zoom token on purpose from my own code?**

Call Zoom's revoke endpoint. POST to `https://zoom.us/oauth/revoke` with a form-encoded body whose `token` field is the access token. The request carries a Basic `Authorization` header built from the base64 of `CLIENT_ID:CLIENT_SECRET`, along with `Content-Type: application/x-www-form-urlencoded`. The example in the Zoom plugin's token-lifecycle guide (anthropics/knowledge-work-plugins) then deletes the user's stored tokens from the database:

```javascript
await axios.post(
  'https://zoom.us/oauth/revoke',
  qs.stringify({
    token: access_token
  }),
  {
    headers: {
      'Authorization': `Basic ${Buffer.from(
        `${CLIENT_ID}:${CLIENT_SECRET}`
      ).toString('base64')}`,
      'Content-Type': 'application/x-www-form-urlencoded'
    }
  }
);

await deleteUserTokens(userId);
```